The Update Deployment endpoint of the Claude API, `POST /v1/deployments/{deployment_id}`, accepts eleven body parameters for a Claude Managed Agents (beta) deployment: `agent`, `async_tools`, `budget`, `description`, `environment_id`, `initial_events`, `metadata`, `name`, `resources`, `schedule` and `vault_ids`. None of them is required. Any field left out of the request keeps the value that it already has, so a body containing only `schedule` changes the schedule and leaves the other ten settings untouched.